Tool output longer than 100,000 characters (roughly 25k tokens) is handled automatically in Claude Managed Agents: it goes into a sandbox file, with a truncated preview. That behavior comes with the ready-made tools `bash`, `read`, `write`, `edit`, `glob`, `grep`, `web_fetch` and `web_search`, all eight of which start out enabled. A developer who wants them does not define each one separately, because together they form the prebuilt toolset, which is switched on with `{"type":"agent_toolset_20260401"}`.